`/analyze-option-vol` is the option volatility command in the LSEG Financial Analytics Plugin, which is kept in Anthropic's anthropics/financial-services repository. It analyzes option volatility using the vol (volatility) surface, the Greeks and a comparison of implied against realized volatility. The plugin's `option-vol-analysis` skill covers vol surface interpretation, the SABR model, Greeks, and implied vs realized vol.